**My desktop app opens Sign in with Claude, my server takes the callback, and the app polls until it's done. I verify `state`, so is this safe?**

It isn't. `state` is the random value that ties a callback to the request that produced it, and a match says nothing about who clicked approve. An attacker can start a sign-in in their copy of your app and send the link to a victim. Once the victim approves, the attacker's polling app receives the result and is signed in as the victim.

With Sign in with Claude (beta), don't take the callback on your back end and relay the outcome to a waiting app, by polling or otherwise. Finish the sign-in on the device where it began.